No extended thinking budgets, summarized-only thinking output, and a single thinking type, adaptive thinking: these three properties describe two models at once. They hold for Claude Fable 5 and equally for Claude Mythos 5. The overlap extends past thinking, because the prompting and scaffolding patterns written for this pair address both models together. A team working with either one can expect thinking to arrive as a summary and should not plan around a thinking budget.